`claude mcp add-from-claude-desktop` is a Claude Code CLI command that copies the MCP servers defined in Claude Desktop's `claude_desktop_config.json` into `~/.claude.json`. It is for macOS and WSL. The copy is needed because the standalone CLI doesn't load servers from `claude_desktop_config.json` on its own.

```bash
claude mcp add-from-claude-desktop
```